"No matplotlib code found in the response." was printed instead of a chart because the Claude Opus 5.5 reply ended in the middle of a table, before reaching a `<code>` block. Extraction needed both `<code>` and `</code>` tags, so there was no code to execute. The request had been made with the Python SDK and `max_tokens=4096`, with the prompt in `messages`:

```python
response = client.messages.create(model="claude-opus-5-5", max_tokens=4096, messages=messages)
```

This outcome was recorded in the sample output of "Using Haiku as a sub-agent", the Claude Cookbook recipe published March 13, 2024.